Property managers answer tenant maintenance requests with an assistant built on Claude Sonnet 5.5. Its developer is picking a Google Cloud offering to host it, and one client has asked that its own team look at whatever safety monitoring flags.

That request calls for Enterprise Frontier Safeguards (EFS), under which the vendor's team or the customer's, not Anthropic's, reviews those findings. For customer traffic, EFS supports four Sonnet models: Claude Sonnet 5.6, Claude Sonnet 5.5, Claude Sonnet 5 and Claude Sonnet 4.6. They are available in beta on the Messages API, on the Claude API and on Claude Models on Google Cloud (Anthropic managed).

The Anthropic managed offering is therefore the one to pick. Claude Models on Google Cloud (Google managed) lists no Sonnet model for EFS, and the same is true of Amazon Bedrock (bedrock-runtime). Anthropic must approve the vendor before it offers EFS.